**Q: For MCP tools on `anthropic_beta_agent`, it looks like the permission choices take no settings of their own and are the same at server level and tool level. Correct?**

Correct. In the Anthropic Terraform provider, an MCP toolset's `permission_policy` has three optional attributes: `always_allow`, `always_ask` and `auto`. The same three appear whether the policy sits in `default_config`, which covers all tools from the server, or in a `configs` entry, which covers one named tool. None of the three has any nested fields in the schema, so each is written as an empty object:

```terraform
mcp_toolset = {
  mcp_server_name = "example-server"
  default_config  = { permission_policy = { auto = {} } }
  configs = [{ name = "example_tool", permission_policy = { always_ask = {} } }]
}
```